**Response fields of Claude Tag List Bundles**

List Bundles, the beta Claude API method at `GET /v1/organizations/claude_tag/bundles`, answers with an object that has two fields. `data` is an array of `BetaClaudeTagBundle` objects: the organization's Claude Tag Bundles on the current page, newest first. `next_page` is either a string or null. As a string it is the cursor for fetching the next page, and it is null on the last page.